**Our collector sits behind a slow proxy and Claude's export says "Timeout". How is that different from the endpoint being unreachable or having a bad cert?**

Each case has its own delivery error for a Claude API OpenTelemetry destination. "Timeout" means the endpoint didn't respond in time. For each request, it must complete the TLS handshake within 5 seconds and send response headers within 5 seconds, and a delivery times out after 10 seconds in total, including any resend.

"Connection failure" appears when the API couldn't connect to the endpoint. "TLS failure" signals a TLS problem, for example with the endpoint's certificate. The API retries all three later, a limited number of times. Measure your proxy against those time limits, because the API disables a destination when all deliveries fail for 24 hours.